**Q:** Is there a quick way to prove the environment variables in our Claude for Government managed settings are really being picked up by Claude Code?

**A:** Run this in a terminal before signing in:

```bash
claude doctor
```

On the standard installer or an npm install, the Claude Code command-line tool should report auto-updates as disabled by `CLAUDE_CODE_DISABLE_NONESSENTIAL_TRAFFIC`. That variable is set to `"1"` in the `env` block of the managed settings, the system-level configuration that administrators deploy, so the report shows the block arrived. Installs from Homebrew, WinGet, or Linux packages give a different result: they report updates as managed by the package manager, so don't expect the "disabled" line there. This applies to Claude Code in Claude for Government, which is in early access.